`mcp_server_name` and `retry_status` are fields carried by the `session.error` event in Claude Managed Agents (beta) when a Model Context Protocol (MCP) server is unreachable or rejects the supplied credential. The first identifies the affected server by the name declared on the agent. Neither failure prevents the session from starting, and the developer can go on interacting with it. Java and PHP spell the fields `mcpServerName` and `retryStatus`.